# Design note: a local cache for transparency log responses

Anthropic keeps a transparency log (beta) for each organization with Access Transparency enabled, and the Compliance API serves it. A client that reads the log repeatedly benefits from local storage, but the resources call for different policies. A *tile* is a block of log data: either a hash tile (SHA-256 hashes) or an entry bundle (leaf entries). A *checkpoint* is the signed statement that commits to every entry so far.

| Resource | Header or rule | Policy |
| --- | --- | --- |
| Full hash tile or entry bundle | `Cache-Control: private, max-age=604800, immutable` | Reuse it, because its content is fixed |
| Partial tile or bundle (`.p/{width}`) | `Cache-Control: private, no-store` | Do not store it |
| Checkpoint | Past ones are never served again | Keep the ones you receive |

**Partial tiles.** A growing tree supersedes them. After a tile fills, its earlier partial address may answer `404` although the full tile is available. The tlog-tiles specification makes the client responsible for retrying at the full address. Standard clients have this fallback already, and a custom client has to add it.

**Checkpoints.** Treat them as records that must survive cache eviction. The API has no way to return a historical checkpoint. A kept one is what lets you call `GET /v1/compliance/transparency_log/consistency?from={size}` with its tree size and obtain proof that the newest published checkpoint extends it.

**Entry bundles.** Their caching headers match those of hash tiles, but their content differs: a bundle is plaintext, holding the canonical bytes of each Access Transparency event. This is the reason every transparency log endpoint demands the same scope as the Activity Feed. A stored bundle therefore contains the event data itself.